Kenji maintains a Model Context Protocol (MCP) tool whose parameter names are written in Japanese. He wants one of them visible to his load balancer and wonders how such a name could ever become an HTTP header.

It doesn't have to. In SEP-2243, the MCP proposal created 2026-02-04 for the Streamable HTTP transport, the `x-mcp-header` schema extension carries a header name that Kenji chooses himself, and the value is mirrored into an `Mcp-Param-{Name}` header:

```json
"地域": {
  "type": "string",
  "x-mcp-header": "Region"
}
```

The name is explicit for three reasons. Header names are limited to ASCII, while tool parameter names may contain arbitrary Unicode. Header names are case-insensitive, whereas JSON Schema property names are case-sensitive. An explicit name also avoids a complex scheme for building header names from nested properties. SEP-2243 is Final, so the current MCP specification governs any later changes.